`agentpolicy environment set <env_id> <name>` maps a self-hosted environment to a policy profile in the openshell-policy quickstart of anthropics/claude-quickstarts. The operator runs it on the sandbox host. Each kind of agent has a self-hosted environment of its own, and an environment that nobody mapped gets no worker. Whoever creates a session chooses its environment, and therefore its profile, so the agents a profile admits should be listed under `profiles.<name>.agents` in `agentpolicy.yaml`. Nothing in a session's or an agent's metadata is read.